A bioinformatics core engineer is putting a data pull into a shell script that will run while nobody is at the keyboard, so a menu waiting for an answer would stall it.

The nextflow-development skill in Anthropic's bio-research plugin offers a non-interactive route in its `sra_geo_fetch.py` script. She first reviews the study's sample groups, which are organized by data type and layout, with the `groups` command. Its output lists the values that `--subset` accepts. She then passes one of those values straight to `download`:

```bash
python scripts/sra_geo_fetch.py groups GSE110004

python scripts/sra_geo_fetch.py download GSE110004 -o ./fastq \
    --subset "RNA-Seq:PAIRED" --parallel 6
```

With "RNA-Seq:PAIRED" as the subset, only the paired-end RNA-Seq FASTQ files of GSE110004 are fetched. The `--parallel 6` flag raises the number of simultaneous downloads from the default of 4 to 6.